After seeing `Skipping connection (recent failure cached; retries automatically in 15 min, or edit the plugin config to retry now)`, Kofi leaves his Claude Code window open, goes to lunch, and returns 40 minutes later. The plugin's ticket-tracking tools are still missing.

Waiting inside the same session doesn't help. When Claude Code skips a plugin's stdio MCP server (the server that supplies those tools) because of a recent failed connection, the session carries on without that server's tools, and Claude Code makes no new attempt in that session once the 15 minutes pass. The automatic retry happens only when a new session or `claude -p` run starts at least 15 minutes after the most recent failed connection. Kofi can start a fresh session now, or stay where he is, run `/mcp`, select the server, and select **Reconnect**.